Helping the defenders of critical infrastructure locate and repair vulnerabilities ahead of attackers was the goal of an exploration that Anthropic described on January 8, 2026. The question was how AI could support that defensive work. Anthropic pursued it jointly with a partner, Pacific Northwest National Laboratory.